**Seeing who must approve a GitHub pull request**

A team that wants each pull request to show whose approval it needs can write those requirements in a policy file inside the repository. Claude Approvals reads that policy and posts the result as a check on the pull requests it evaluates. GitHub's branch rules keep the final say over merging. Until the **Claude Approvals** check is marked as required in GitHub, a pull request that hasn't met the policy isn't held back by it.